**Q: If I pass text containing `$1` or `$ARGUMENTS` as an argument to a Claude Code skill, does it get expanded a second time?**

It doesn't. Claude Code inserts argument values as literal text and leaves placeholder-like strings such as `$1` or `$ARGUMENTS` inside them unexpanded. Suppose the skill's `SKILL.md` body is `Summarize $0`, where `$0` stands for the first argument, and you run:

```text
/summarize "$ARGUMENTS from yesterday"
```

Claude receives `Summarize $ARGUMENTS from yesterday`, with the dollar-sign token intact.

The `${CLAUDE_*}` variables are handled differently. Claude Code still replaces variables such as `${CLAUDE_SKILL_DIR}`, the directory containing `SKILL.md`, after it has inserted the arguments.